**Checking and correcting Claude Tag channel memory**

Channel memory in Claude Tag, the rules and answers saved for a Slack channel, can be reviewed and fixed after the fact. To see what is stored, such as brand voice rules, post this in the channel:

```text
@Claude what do you remember about this channel?
```

If an entry is wrong or outdated, tell Claude to update it. Corrections matter because Claude follows saved tone and terminology rules in every later draft in that channel.